A code reviewer at an online plant nursery flags a pull request: the product-description job leaves every finished agent session lying around. The author wonders which cleanup call belongs at the end of the run.

In Claude Managed Agents, neither call belongs there by default. A finished session left in place remains the debugging record in the Console session viewer. If a description calls a toxic shrub pet-safe, that record is where the team investigates.

Both SDK cleanup calls are irreversible:

```
client.beta.sessions.archive(sessionId)
client.beta.sessions.delete(sessionId)
```

Archiving makes the session read-only, and there is no unarchive. Deleting is permanent. Either one should run only when the user explicitly asks for it, for example when the catalog manager requests removal of a specific session. The pull request's current behavior, leaving sessions alone after a run, is the recommended one.